Clicking quickly through setup screens, an engineer left every default untouched while linking an energy-bill explainer on Azure to Claude. Her app registration sets `api.requestedAccessTokenVersion: 2`, and the token exchange is refused.

The likely cause is one selector. In the Claude Console's **Connect workload** wizard, which configures Workload Identity Federation, the **Microsoft Entra** tile includes a **Token issuer** selector that defaults to v1. Its setting has to agree with the version of token that Entra issues:

- Choose **v2.0 (login.microsoftonline.com)** for v2.0 tokens.
- Choose **v1 (sts.windows.net)** for v1.0 tokens.

The choice matters because the registered `issuer_url` must match the token's `iss` claim exactly, and the two versions carry different issuer URLs. Her registration produces v2.0 tokens, so the v1 default is wrong for it. Anyone unsure of the version can decode a sample token and read the `ver` claim.